Anthropic's Small Business plugin has eleven command folders: `/report-pack`, `/pay-the-bills`, `/restock`, `/grow-pipeline`, `/marketing-monday`, `/reactivate`, `/plan-payroll`, `/close-month`, `/tax-prep`, `/monday-brief` and `/call-list`. A twelfth flow, the scheduled inquiry chain, has no folder of its own and lives inside the `speed-to-lead` skill. Its gate, meaning the connectors needed to start, matches that of `speed-to-lead` (HubSpot + Gmail).